**Q: How long can the social studies teacher plan from `k12-lesson-differentiation` be, and what gets cut if it runs over?**

The teacher plan, identified as `id: teacher_plan` in Anthropic's `k12-lesson-differentiation` skill, is capped at 3 pages, which the social studies reference translates into a budget of about 1,200 rendered words. When a draft runs long, Claude is told to tighten the tier sections and the overview before touching the closers, which are Flexible Grouping, Why this works and Next Steps. Two items are protected outright: "Why this works (1)" and "Why this works (2)" are required and cannot be dropped to meet the length budget. Tier section prose is what gets cut first.